**Post-Incident Review (Illustrative): A Faster Poll That Lost Records**

**What happened.** A team read the Compliance API Activity Feed by window polling, with each request bounded by `created_at.gte` and `created_at.lt`. To make a dashboard fresher, an engineer moved `created_at.lt` to five seconds before the current time. Every request succeeded. Weeks later, a manual re-query of an old range returned activities that the team's store did not contain.

**Cause.** The feed's documented indexing lag is 1 minute, and Security posture activities can take longer. An upper bound too close to the present closes a window before its newest activities are queryable. When `created_at.gte` then advances past them, no later window can recover them. The drop is silent and, for a job that only moves forward, permanent.

**Contributing factor.** The team assumed that perfectly tiled windows guaranteed completeness. They do not: any activity that indexes after its window has closed is absent from all later windows.

**Fixes.**

- The upper bound was returned to at least 1 minute in the past, and the figure is now treated as a hard floor.
- The store now deduplicates on the activity `id`, so reading a record twice is harmless.
- A periodic reconciliation pass re-queries an older window. Overlapping each new window with the previous one by a few minutes was the other available safeguard.

**Follow-up.** The real goal was low latency, which points to the feed's other pattern. Cursor-driven incremental reads persist a cursor from one response and pass it on the next request. They fit when a pipeline wants the shortest delay between an activity occurring and its ingestion, wants to skip pages it has already drained, and has durable storage for the cursor between runs. The dashboard meets all three conditions and is being moved to cursors.